**claude-sonnet-4-6 and claude-mythos-preview in the Anthropic Python SDK**

The model `claude-sonnet-4-6` entered the Anthropic Python SDK with version 0.80.0, released on 2026-02-17. Support for `claude-mythos-preview` came later, in version 0.90.0, released on 2026-04-07. In both cases the model was the only feature of its release. A Python project on a version from 0.80.0 through 0.89.0 has the `claude-sonnet-4-6` addition but predates the `claude-mythos-preview` one.